**Pre-merge checklist for OpenTelemetry tracing with the Anthropic Java SDK**

Go through these items before merging a change that traces Claude API calls from Java. A tracer provider is the OpenTelemetry object that produces spans, the records of work that make up a trace.

1. **The steps run in order.** The code builds an `SdkTracerProvider`, registers it through `OpenTelemetrySdk.builder()...buildAndRegisterGlobal()`, creates the client with `AnthropicOkHttpClient.fromEnv()`, makes its calls, and ends with `tracerProvider.close()`. No call that should be traced comes before the registration.

2. **The client is built with `fromEnv()` if the environment is meant to configure it.** A client built without it never reads the OpenTelemetry environment variables.

3. **Imports come from the right packages.** `RequestOptions` lives one level up, in `com.anthropic.core`. The three tracing classes share the `com.anthropic.core.opentelemetry` package.

```java
import com.anthropic.core.RequestOptions;
import com.anthropic.core.opentelemetry.OpenTelemetryContentMode;
import com.anthropic.core.opentelemetry.OpenTelemetryOptions;
import com.anthropic.core.opentelemetry.OpenTelemetryRequestOptions;
```

4. **A customized client has this shape.** When the client needs its own tracer provider and the `CONTENT` content mode, the provider is set on the top-level options and the content mode on the nested trace options. Both start from `envOptions`, which keeps the values that `fromEnv()` read.

```java
var envOptions = OpenTelemetryOptions.fromEnv();
var client = AnthropicOkHttpClient.builder()
    .fromEnv()
    .openTelemetry(envOptions.toBuilder()
        .tracerProvider(tracerProvider)
        .traces(envOptions.traces().toBuilder()
            .contentMode(OpenTelemetryContentMode.CONTENT)
            .build())
        .build())
    .build();
```

5. **Every builder is closed.** The listing has three `.build()` calls: one for the trace options, one for the `OpenTelemetryOptions`, and one for the client.